**If I run the Enterprise Search digest command with no flags, I get the last 24 hours, right?**

Yes. In the Enterprise Search plugin from Anthropic's anthropics/knowledge-work-plugins repository, the digest command treats `--daily` as the default when no flag is specified, and `--daily` covers the last 24 hours. For a longer window, `--weekly` covers the last 7 days. A third option, `--since`, sets a custom range. The skill file lists the arguments in its `argument-hint` field:

```
argument-hint: "[--daily | --weekly | --since <date>]"
```

Reading these flags to determine the time window is the first step that the skill gives Claude.